**Preparing two devices for a data copy**

Chats made on a new device vanish from the app when an administrator copies the old device's files over existing ones and replaces those with matching names. The procedure for Claude Desktop on third-party (3P) starts differently. First the app is fully quit on the old and new devices, with the user still signed in; a closed window does not count as quitting. Then, if the new device has one, its application-data directory is deleted, which also erases whatever the user created in it.